**Q: Which knobs can I set per fallback model to hold costs down in Claude's server-side fallback?**

Each entry in the `fallbacks` field accepts settings for its own attempt. Server-side fallback is a Claude API beta that retries a refused request on another model, and the per-entry controls cover two things.

* **How much the model writes:** set `max_tokens` or `output_config.effort` on the entry to limit what that fallback model produces.
* **How fast it runs:** set `speed` to `null` on the entry to run the attempt at standard speed and standard prices.

The speed setting matters for cost because an attempt that runs in fast mode follows fast mode pricing. Every billed attempt is charged at the prices of the model that ran it.